**I added `blockedMarketplaces` to a Claude Code settings file on my laptop, but the repo can still be added in claude.ai. Why?**

A settings file on a computer has local reach only. When `strictKnownMarketplaces` (the allowlist of plugin marketplaces) or `blockedMarketplaces` (the blocklist) is set there, it affects Claude Code on that one computer and has no effect on claude.ai.

To have claude.ai refuse the repository for your Team or Enterprise organization, an Owner must add the key under **Managed settings** at **Organization settings > Claude Code**. From then on, Claude checks each Git repository someone adds as a marketplace in claude.ai, and Claude Code applies the same lists to its own marketplaces. A marketplace that was already added before the lists were set stays in place in claude.ai.